**Why a shuffled plugin list keeps its old order in Claude Tag**

Imagine a Bundle holding plugins A and B, in that order. You send D, B, C, A, and the update succeeds. The stored result is A, B, D, C: the two retained plugins hold their positions, and the new ones follow in request order. Rearranging existing plugins isn't possible through this request, which is Update Bundle Plugins in the beta Claude Tag API (Claude Enterprise organizations only).